An online shop's support bot should lose one tool and gain another as a ticket changes state. The developer writes the blocks that add and remove tools mid-chat, looks for SDK types for them around the usual message-creation call, and is about to hand-write type definitions.

The types already exist in a different place. Mid-conversation tool changes are a Claude API beta, and the Claude SDKs type the `tool_addition` and `tool_removal` blocks on `client.beta.messages`. In Python, the request goes through that namespace with the beta flag:

```python
client.beta.messages.create(
    model="claude-opus-5-6", max_tokens=1024,
    betas=["inline-tools-2026-09-15"],
    tools=tools,
    messages=[...],
)
```

Here `tools` is the list declared at the start of the conversation, and the blocks travel inside a `{"role": "system", ...}` message appended to `messages`. The flag `mid-conversation-tool-changes-2026-07-01` also works for changes made by reference.